**Q: My understanding is that Substrate Claim Status in Claude passes back whatever raw response the payer sends. Is that right?**

No. According to its Claude marketplace listing, the Substrate Claim Status plugin returns "concise normalized results" for authorized revenue-cycle teams. Normalized means put into a consistent form.

The listing describes three things that Substrate does with a healthcare claim inquiry. First, it routes the inquiry to the appropriate payer. Second, it requests payer-specific matching information when that is needed, so you may be asked for more details on some inquiries. Third, it returns the concise normalized results. The listing names authorized revenue-cycle teams as the recipients of those results, and it states that a Substrate account is required.